**Briefing: two kinds of default property in HubSpot**

`references/api.md` is the HubSpot CRM API endpoint reference of the hubspot-api skill, within the hubspot plugin of Anthropic's claude-tag-plugins GitHub repository. It leaves the bearer header and the `hsapi()` helper to the skill's `SKILL.md`, and it tells readers to keep `v3`/`v4` paths and date-based paths out of the same workflow. It gives two lists of default properties that serve different purposes.

**Returned by default.** When a request omits `properties=`, HubSpot sends back a short set, and the reference advises always passing `properties=` explicitly in real usage.

- Contacts: `hs_object_id`, `createdate`, `lastmodifieddate`, `email`, `firstname`, `lastname`
- Companies: `hs_object_id`, `createdate`, `hs_lastmodifieddate`, `name`, `domain`
- Deals: `hs_object_id`, `createdate`, `hs_lastmodifieddate`, `dealname`, `amount`, `closedate`, `pipeline`, `dealstage`
- Tickets: `hs_object_id`, `createdate`, `hs_lastmodifieddate`, `subject`, `content`, `hs_pipeline`, `hs_pipeline_stage`, `hs_ticket_priority`

Properties such as `hubspot_owner_id`, a deal's `hs_is_closed_won` and a ticket's `closed_date` arrive only on request.

**Searched by default.** The `query` field of a search request covers another set.

- Contacts: `firstname`, `lastname`, `email`, `phone`, `hs_additional_emails`, `fax`, `mobilephone`, `company`, `hs_marketable_until_renewal`
- Companies: `name`, `domain`, `website`, `phone`
- Deals: `dealname`, `pipeline`, `dealstage`, `description`, `dealtype`
- Tickets: `subject`, `content`, `hs_pipeline_stage`, `hs_ticket_category`, `hs_ticket_id`

The lists overlap only in part. A contact's `phone` is searchable through `query` but is not returned by default, and a deal's `amount` is returned by default but is not among the searchable defaults.